An app that toggles Claude's reasoning on for one request and off for the next loses its cache hits on messages. In the Claude API, cached messages miss the prompt cache when that configuration switches between requests, for example `"adaptive"` on one call and `"disabled"` on another, where the model accepts `"disabled"`. The value responsible is the thinking type, the `type` key in the `thinking` field.